# The `BetaMessageBatch` object in the Message Batches API

The Message Batches API processes large volumes of Claude Messages requests asynchronously at 50% lower cost. Since answers do not come back at submission time, a program follows a batch by retrieving an object that describes it. The Claude Cookbook tutorial on batches, published October 8, 2024, does this with the Anthropic Python SDK's beta namespace:

```python
import anthropic

client = anthropic.Anthropic()
batch = client.beta.messages.batches.retrieve(batch_id)
```

The call returns a `BetaMessageBatch`, whose nine fields fall into four groups.

**Identity.** The `id` field holds a string beginning with `msgbatch_`, such as `msgbatch_011FAkvqkL8pEskdyS3xdmNW`. The `type` field reads `'message_batch'`.

**Time.** Four fields concern timing: `created_at`, `ended_at`, `expires_at` and `cancel_initiated_at`. In the tutorial's output, expiry fell exactly 24 hours after creation: the batch created on 2024-10-08 at 00:23:58 UTC showed an `expires_at` of 2024-10-09 at 00:23:58 UTC.

**Progress.** The `processing_status` field gives the state of the batch as a whole, while `request_counts` tallies its requests in five counters: `canceled`, `errored`, `expired`, `processing` and `succeeded`. The tutorial's four-request batch reported `processing=4, succeeded=0` at each poll before it finished and `processing=0, succeeded=4` afterward, with no intermediate values in between.

**Output.** The last field, `results_url`, points to the batch's results.

Claude's answers are not among these fields. The object describes the batch, and the tutorial reads the individual responses through a separate call, `client.beta.messages.batches.results(batch_id)`.